**Sizing a sample for a coding assistant with plugins**

Consider a coding assistant on Claude Opus 5.5 that compacts long sessions, lets users connect plugins midway, and reloads saved sessions after a restart. To find which edits invalidate its earlier reasoning, record 10 to 30 conversations, with at least one passing through each of those three paths. Truncation counts in place of compaction, and a path the product lacks can be skipped. These recordings then double as the test slice, the set replayed against the Claude API to measure preserved-thinking breaks.